**Checking a tunnel from the shell**

To fetch an MCP tunnel from a terminal, put the tunnel's `tnl_...` ID in `TUNNEL_ID` and the API key in `ANTHROPIC_API_KEY`, then run:

```bash
curl https://api.anthropic.com/v1/tunnels/$TUNNEL_ID \
    -H 'anthropic-version: 2026-10-21' \
    -H 'anthropic-beta: mcp-tunnels-2026-06-22' \
    -H "Authorization: Bearer $ANTHROPIC_API_KEY"
```

The key travels in the `Authorization` header as a Bearer token, and the `anthropic-beta` line is mandatory. This command calls Get Tunnel in the Claude API's Tunnels API, a research preview that can change with no deprecation period.